**Worked example: a couple's retirement plan in Claude Opus 5.5**

A 52-year-old who hopes to retire at 62 uploads tax returns, investment statements, Social Security estimates and a budget to Claude. The prompt names no method. It lists about $1.2M across a 401(k), Roth IRA and taxable brokerage, two incomes of $185K and $95K, spending near $8,500 a month and a 2031 mortgage payoff, and asks, "Where does this plan break and what are the highest-leverage moves?" Claude Opus 5.5 works out the analytical approach from that context.

Its reply includes a financial snapshot and Monte Carlo results, which summarize simulated outcomes: the estimated success rate to age 92, the median portfolio at key ages and the 10th-percentile downside. Different assumptions would move these numbers meaningfully. It flags sequence-of-returns risk, meaning the damage from a bear market early in retirement, and names three strategies with the largest modeled impact: a Roth conversion ladder, delaying Social Security to 70, and a two-year cash buffer.

The first follow-up introduces a setback: "What if I lose my job at 57 and can only find work at $120K? How does that change the Roth conversion window?" Opus 5.5 re-runs the entire analysis and follows that one change through income, taxes, withdrawal sequences and long-term success rate.

The second follow-up looks for blind spots: "What would a financial planner flag about this plan that I haven't asked about?" A prompt like this draws out issues the user never raised, such as a narrow conversion window created by a tax bracket transition, or a withdrawal order that saves money over decades.

All of this is modeled only from what the couple supplied, so they should review each strategy with a fee-only financial planner or CPA before acting.